Finishing one task in an international expansion project can free others that were waiting on it. To catch this, each tracker item newly set to `done` is checked for whether it unblocks other items, and those that it unblocks are flagged as now actionable. Claude runs this check while applying updates to the tracker file, following the `expansion-update` skill in the employment-legal plugin of Anthropic's claude-for-legal GitHub repository.